An action instance in Anthropic's email-agent demo, a local-development application in anthropics/claude-agent-sdk-demos, is shown as an object with two fields. The `templateId` field names the action template, the reusable definition of an email operation, and `params` holds the parameter values. The action-creator skill illustrates the shape with an invented example about an overdue invoice:

```
{
  templateId: "send_payment_reminder_acme",
  params: { invoiceNumber: "INV-2024-001", amount: "$5,000", daysPastDue: 15 }
}
```

Here the template is a payment reminder, and the three params are `invoiceNumber`, `amount` and `daysPastDue`.